**I was going to symlink my AWS config into the directory Claude Desktop reads, and drop my `credential_process` script in my home folder. Any problem with that?**

Both parts go against the guidance for `inferenceBedrockAwsDir`, the key in Claude Desktop on 3P (third-party inference) that names the folder with AWS config and credentials. The AWS files should be regular files, not links, and they belong in a folder of their own. Any `credential_process` program should sit in a location where the user cannot write, so move the script somewhere that your account can't modify.

If your inference provider is Bedrock Mantle, the key is ignored altogether, since Mantle uses a bearer token.